**Q: I logged the wrong date for an event in a matter's history using the claude-for-legal litigation plugin. How do I fix it?**

Add a new entry that records the correction, and leave the original entry as it is. Matter history in the `litigation-legal` plugin is append-only. Each matter has its own `history.md` file, an append-only event log kept in that matter's folder under `matters/`, and the plugin's README gives this rule for errors: "If something was wrong, note the correction as a new entry — don't edit the past." The history then contains both the mistaken date as first recorded and the later entry that corrects it.